# Design note: schema retrieval for a growing database in Text to SQL with Claude

**Background.** In the Claude Cookbook guide "Text to SQL with Claude" (September 23, 2024), retrieval augmented generation (RAG) selects the schema text that goes into Claude's prompt. Each column is embedded in a vector database as `Table: ..., Column: ..., Type: ...`, and the entries most similar to the user's question are inserted into the prompt. As the database grows, retrieval has to keep finding the most relevant and current information. The guide proposes the following measures as next steps rather than implementing them.

**Narrow the candidates.** A recent usage filter admits a table to the RAG lookup only if it has been queried a certain number of times within a set timeframe, which favors fresh, actively maintained data.

**Order the candidates.** Query frequency ranking sorts RAG results by how often each table is queried in production, so commonly used data comes first.

**Stay in sync.** A system should update the vector database whenever schemas change.

**Embed more than names.** Context-aware embeddings capture table relationships and usage patterns along with the names, with the aim of improving search relevance.

**Show real rows.** After the tables are chosen, a few rows of actual data for each relevant table can be added beside the schema to help Claude write better SQL. The guide's format is a tagged block with a header row and pipe-separated values:

```
<data_sample>
Sample data for employees table:
id | name | age | department_id | salary | hire_date
1 | John Doe | 35 | 2 | 75000.0 | 2020-01-15
2 | Jane Smith | 28 | 3 | 65000.0 | 2021-03-01
</data_sample>
```